An internal writing assistant has a model dropdown and a "skip reasoning" checkbox beside it. The developer wants to know for which models the checkbox makes sense.

The current models use adaptive thinking, in which the model decides how much to think, steered by the effort parameter. Whether it is always on varies:

| Model | Thinking |
| :-- | :-- |
| Claude Fable 5.2 | Adaptive (always on) |
| Claude Opus 5.6 | Adaptive (always on) |
| Claude Sonnet 5.6 | Adaptive (always on) |
| Claude Haiku 5.5 | Adaptive |

For Claude Fable 5.2, Claude Opus 5.6, and Claude Sonnet 5.6, the checkbox promises something the models do not offer, since thinking is always on. An effort selector is the fitting replacement for those three. Claude Haiku 5.5 also has adaptive thinking but lacks the "always on" qualifier, so the interface code should treat it as a separate case.